Narrowing the history of a Claude Managed Agents memory store on Amazon Bedrock to a time window takes a start time and an end time in date-time format. The beta List Memory Versions endpoint counts both ends as part of the window: a version written at the exact start or exact end still appears. The earliest time to include goes in the `created_at[gte]` query parameter, and the latest goes in `created_at[lte]`.

```http
GET /anthropic/v1/memory_stores/{memory_store_id}/memory_versions?created_at[gte]=2026-03-15T00:00:00Z&created_at[lte]=2026-03-15T23:59:59Z
```